**How do I get an agent to pull a Go module from our own domain, `go.example.com`, when the sandbox network is restricted?**

It takes two steps in a Claude Managed Agents (beta) cloud environment with `limited` networking.

First, add `go.example.com` to `allowed_hosts`, the environment's list of reachable hosts. If a different host stores the module's code, add that one as well.

Second, have the agent run this command before it fetches the module, and repeat it in each session:

```bash
go env -w GOPRIVATE=go.example.com
```

Several hosts go in one value, separated by commas:

```bash
go env -w GOPRIVATE=go.example.com,code.example.com
```

Every session gets a fresh Linux container, even when sessions share an environment. `GOPRIVATE` stops Go from verifying the module against `sum.golang.org`, so apply it only to hosts you trust.